The launch-watcher agent in Anthropic's claude-for-legal Product Counsel Plugin is limited by its definition file to flagging. Three things are ruled out. It does not run full launch reviews: "it flags, a human reviews". It does not block launches, and it makes no changes to ticket status. It also does not ping product managers directly; it posts to the legal channel, and counsel reaches out if that is needed.